HTTP 429 responses that no retry clears can mean that a Claude Platform on AWS organization has spent all that its usage tier allows for the calendar month. Two events end that state: the next month beginning at 00:00 UTC on its first day, or a move to a higher tier. Asking for a higher tier is therefore the way to get access back without waiting. The ceiling involved is the monthly spend cap, which Start, Build, and Scale each carry.